A test run fails on one prompt, and the developer wants to note exactly which Claude API request it was. If the run used an OpenAI SDK pointed at `https://api.anthropic.com/v1/`, the identifier sits in a response header that follows OpenAI's naming. Anthropic's compatibility layer, the feature that makes such OpenAI SDK calls possible, puts the request ID in `x-request-id` in place of the `request-id` header, and supports `x-request-id` fully.